A C# developer is adding a tutoring chat to a language-learning app. She needs types for the student's turns, Claude's earlier replies, the returned text and a dictionary lookup tool, and she has been hunting for a separate import for each one.

For non-beta calls to the Claude API, the Anthropic C# SDK keeps all of these in one namespace:

```csharp
using Anthropic.Models.Messages;
```

The request is a `MessageCreateParams`, and `Model` is in the same place. The student's and tutor's turns map to `UserMessageParam` and `AssistantMessageParam`. Response content is represented by `ContentBlock`, `TextBlock` and `ToolUseBlock`, and the dictionary's answer goes back as a `ToolResultBlockParam`. The `Tool*` classes, which define tools, are here too, as is `Speed`. These non-beta request and response types are the ones used with `client.Messages.*`.